A translation agency's developer has been searching the cluster for the screen that manages the link between Claude and the agency's glossary server. She also wonders whether to redo its initialization while she is there.

That link is a Claude Enterprise MCP tunnel, and its page is in claude.ai, under **Organization settings > Tunnels** at https://claude.ai/admin-settings/tunnels. The person who opens it is an Owner, a term that covers both the Owner and the Primary Owner roles. If she holds neither role, she asks a colleague who does.

She should leave the initialization alone for now. Running setup again and revoking a certificate authority (CA) are both repair actions. The time for either one is when a documented step or fix points to it, and nothing has pointed her there.